To see what is scheduled for a single day or across a range of dates, a roofing team can ask Claude for its calendar, labor and delivery schedules. Project activity timelines and per-user activity timelines can be read in the same way, and saved reports can be run on request. All of this comes from the Trussi roofing CRM (customer relationship management system) by way of the Trussi AI plugin in the Claude marketplace.